**Prerequisites for the Zoom Recording Download Pipeline**

The Recording Download Pipeline in the partner-built Zoom plugin (anthropics/knowledge-work-plugins) automatically copies Zoom Meeting cloud recordings to storage you own, and it has four prerequisites. Cloud recording must be enabled. You need a webhook endpoint, which is where recording events arrive. You need a storage bucket in S3, GCS (Google Cloud Storage), Azure or a similar service. Finally, the `recording:read` scope is required.